The size-rank-deflate procedure reconciles Claude API savings estimates that overlap. First, each lever's savings ceiling (the most it could save) is computed unconditionally, as if no other lever existed. Second, the levers are ranked by those ceilings. Third, each ceiling is reduced by whatever it shares with the levers ranked above it. Higher-ranked levers therefore keep the credit for shared tokens, and the shortlist can never add up to more than the bill itself.